**My client's team lives in Office and Google Workspace, and I've got a mix of things built in Claude. What formats can I hand over?**

The export format depends on the kind of artifact (the work Claude builds beside your chat). Options include:

- A deck goes out as PowerPoint or Google Slides.
- A doc goes out as Word or Google Docs.
- A sheet goes out as Excel or CSV.
- A whiteboard goes out as a PNG image.
- An animation goes out as an MP4 video.

So your decks and docs can go to your client in either Office or Google formats. To export, open Share or the artifact's title menu in Claude and choose Export, then select the format your client needs.